**Is the agent being handed an empty answer?**

A bug ticket at a furniture-assembly instructions startup reads: "the guidance is blank, so the agent gets nothing." The developer saw `[{"type": "redacted"}]` in the event stream and fears that consultations are wasted.

They aren't. In Claude Managed Agents (beta), an advisor is a model that the primary thread consults mid-turn. When it returns redacted results, as `claude-opus-5-6` does, the placeholder replaces the advice on every client surface, while the agent reads the full advice server-side.

Two rules follow for client code. It should branch on block type and handle both `text` and `redacted`, since an advisor model's policy can change without any change to the API. It must also never send a `redacted` block: an event containing one is rejected with a 400 validation error, so code that echoes received content back has to drop such blocks. Advisor models aren't available on Amazon Bedrock.